**I assumed Bolta for Social Media was just a connector and nothing else. Is that right?**

That's mistaken. The Bolta for Social Media plugin in the Claude marketplace does include a connector, named Bolta, which connects to mcp.bolta.ai, but its listing shows three more components alongside it. The one called bolta runs social media in Bolta, from drafting posts to answering comments. A second, clearing-house, reads what is waiting for your yes and returns approve, edit or drop advice. The third, community-triage, sorts waiting comments and mentions into reply, leave or hand to a person.